The `serviceAccountToken` projection in Kubernetes keeps a current JWT at the volume's mount path. It writes a fresh token there and rotates it before the period given in `expirationSeconds` has elapsed.

```yaml
- serviceAccountToken:
    audience: https://api.anthropic.com
    expirationSeconds: 600
    path: token
```

When the token is meant for Claude API Workload Identity Federation (WIF), choose the audience and the lifetime to be the ones that your federation rule expects.